Years of fixes on a stamping press are recorded in the short comments that technicians typed when they finished each job. A veteran millwright worries that those comments vanish if Claude only gets a file exported from the maintenance system.

They come through. In the Claude for Manufacturing plugin, the `breakdown-diagnosis` skill keeps the maintenance history even when no connector to the CMMS (the plant's maintenance management system) is live. That history includes the free-text close-out notes, the comments written when a work order is closed. The notes are a field on the work order record, so they export cleanly with it.

This matters because the skill calls the close-out notes its highest-value input. With them present, its core reasoning stays intact when it works from an export, and the millwright's comments on the press remain available as evidence.